Deletions, host file access, code execution, network grants, remote compute, MCP tools, and skill persistence all require passing a gate controlled by human approval in Anthropic's Claude Science research app. The component that enforces the gate is the human-approval broker. Beneath it, outbound network traffic is denied by default, a property of the OS-level sandbox on which Claude Science runs its agents.